# The claims ledger in the math-proof siege skill

The `/math-proof:siege` skill, part of the math-proof plugin for Claude Code, attacks a hard mathematics problem in rounds. A sub-agent called the judge writes queries for independent workers and keeps a numbered ledger of claims marked PROVED, REFUTED or OPEN. The judge's instructions for each planning step are called the plan brief.

The plan brief asks for ledger lines of one sentence each. Its reason is that the full ledger travels verbatim into every later round and into the final proof assembly, so it is "the one memory of this attempt that cannot fold away."

Two tags mark special lines. The headline goal carries [GOAL] directly after its status word, as in "PROVED: [GOAL] …" or "OPEN: [GOAL] …". The [AUDIT] tag goes on a PROVED line recording that a separate verify query checked a complete written proof chain. Such a line names the query's locator, meaning its result file stem such as round2_q3, and cites the certified [GOAL] entry by number as "entry N" or "#N".

Only the newest [GOAL] line in force counts. A second [GOAL] line for the same claim is therefore written only when the status changes, or when the judge returns to an earlier goal, and never to improve the wording. A status change means OPEN becoming PROVED or REFUTED, or a return to OPEN after a verify query finds a gap, in which case the PROVED line is also retracted.

Timing matters because audits cite numbers. The settled line is written in the very round whose result files first hold the complete written proof, so the verify queries composed in that step certify a line that already has its number when their answers return. Numbering continues from the last entry of DIR/ledger.md, DIR being the run directory, in file order.